Claude Code has two jobs in the enterprise-readiness advice that Anthropic's Founder's Playbook gives to Scale-stage founders. The first is to audit and harden the codebase against the specific reliability and security standards that enterprise contracts require. The second is to build out technical support infrastructure that Discord-based community support never had to provide: logging, monitoring, incident response tooling and the observability layer that makes SLAs (service-level agreements) actually enforceable.